**Q: Experienced with SQL, newer to prompting. Where in a Claude prompt do sample question-and-SQL pairs go relative to the schema and the real question?**

Put them between the two. The Python function `generate_prompt_with_examples(schema, query)` in the Claude Cookbook guide "Text to SQL with Claude" (September 23, 2024) builds a few-shot prompt, meaning one with worked input-output pairs. The pairs sit inside `<examples>` tags, after `<schema>` and before `<query>`. The function defines `examples` as a string of pairs, then returns:

```python
return f"""
You are an AI assistant that converts natural language queries into SQL.
Given the following SQL database schema:

<schema>
{schema}
</schema>

Here are some examples of natural language queries and their corresponding SQL:

<examples>
{examples}
</examples>

Now, convert the following natural language query into SQL:
<query>
{query}
</query>

Provide only the SQL query in your response, enclosed within <sql> tags.
"""
```

The last line still asks `claude-sonnet-5-5` for only the SQL in `<sql>` tags.